**Q: For the Financial Data Analyst in claude-quickstarts, charts are supposed to be done with Recharts, yes? And how do I run the thing?**

Yes. The repository's CLAUDE.md guide names Recharts as the library for data visualization in the Financial Data Analyst, the quickstart that analyzes financial data via chat. The rest of its code style is strict-mode TypeScript with proper type definitions, function components with type annotations, and React hooks for state management.

Four npm commands cover setup and development:

```bash
npm install
npm run dev
npm run lint
npm run build
```

The first installs dependencies, `npm run dev` starts the dev server, `npm run lint` runs the linter, and `npm run build` builds the project.